**Predicting the schema from a Go struct**

*I've hand-written JSON schemas for Claude tools for a long time and want to map that onto the Go SDK's reflection. Where do property names, types and the required list come from?*

All three come from the input struct when you use the Go tool runner (beta). The `json:` tag names the property, an `int` field gets `"type": "integer"`, and each field tagged `required` joins the `"required"` array. Take this struct:

```go
type CalculateSumInput struct {
	A int `json:"a" jsonschema:"required,description=First number"`
	B int `json:"b" jsonschema:"required,description=Second number"`
}
```

It yields this `input_schema`, with lowercase names taken from the tags and both fields listed as required:

```json
{
  "type": "object",
  "properties": {
    "a": { "type": "integer", "description": "First number" },
    "b": { "type": "integer", "description": "Second number" }
  },
  "required": ["a", "b"]
}
```